**The mount note and the `instructions` it carries**

The mount note is a brief description that Claude Managed Agents adds to the system prompt automatically for every attached memory store (beta). It contains five items: the store's display name, its mount path, its access mode, its `description`, and any `instructions`. The last item is optional. It is guidance about using the store in this particular session, and it is capped at 4,096 characters. In a Python `resources` entry it looks like this:

```python
{
    "type": "memory_store",
    "memory_store_id": store.id,
    "instructions": "Record new project conventions here.",
}
```